**"Batches don't mix" after scvi-tools integration**

"Batches don't mix" is an integration issue in the scvi-tools troubleshooting guide of Anthropic's Bio-Research plugin (anthropics/knowledge-work-plugins). The guide blames too few shared features, strong biological differences or technical issues. It proposes four steps: check gene overlap between batches, select more highly variable genes (HVGs) with scanpy, train longer, and increase the latent dimensions.

```python
for batch in adata.obs['batch'].unique():
    batch_genes = adata[adata.obs['batch'] == batch].var_names
    print(f"{batch}: {len(batch_genes)} genes")

sc.pp.highly_variable_genes(adata, n_top_genes=4000, batch_key="batch")

model.train(max_epochs=400)

model = scvi.model.SCVI(adata, n_latent=50)
```